**Q: Why do software teams get so much more use out of agents than other departments do?**

Anthropic's article "Don't let infrastructure slow down your agent build" (December 14, 2026) offers a partial explanation, framed as what Anthropic thinks is part of the reason. Software teams already have what an agent needs: code it can read, a place to run, and tests that show whether the work is right. Most teams in an enterprise don't start with these.

The pattern it explains comes from Anthropic's analysis, made earlier in 2026, of nearly a million agent tool calls on its public API. Almost half were for software engineering, while finance, sales and customer service were each only a few percent.